**Which calls does the client-side fallback middleware for Claude refusals actually cover? Half of ours seem to be ignored.**

It covers calls to the beta Messages methods and nothing else. The middleware is the client-side piece that retries a refused request on another model, and a call made through any other method goes out without fallback from it. If Claude declines such a call, the refusal reaches your code even though fallback is set up.

Go through the calls that seem ignored and check which methods they use. For the ones that aren't beta Messages methods, the middleware won't step in, so test `stop_reason` for `refusal` and retry on another model yourself if the refusal category allows it.